**`stream.get_final_message()` in the orchestration mode example (Python SDK)**

`stream.get_final_message()` gives a subagent, a nested agent loop assigned one subtask, the complete response for its current turn. Anthropic's orchestration mode example for the Claude API calls it inside the `with` block that opens the stream, then records `response.content` as an assistant turn.

```python
with client.messages.stream(
    model=model,
    max_tokens=64000,
    system=subagent_system,
    output_config={"effort": EFFORT},
    tools=[BASH_TOOL, REPORT_TOOL],
    messages=messages,
    timeout=REQUEST_TIMEOUT_SECONDS,
) as stream:
    response = stream.get_final_message()
messages.append({"role": "assistant", "content": response.content})
```

Here `EFFORT` is `"xhigh"`, and `REQUEST_TIMEOUT_SECONDS` is 600.